**`resultType: "task"` in an MCP answer to Claude Code**

`resultType` set to `"task"` marks a Model Context Protocol (MCP) server's reply to `tools/call` as a task, meaning long-running work that Claude Code checks on later. Without the field, Claude Code treats the reply as a plain result. The task object is itself the JSON-RPC `result` of the response, and it needs no `content` array. This example includes the optional `statusMessage` and `pollIntervalMs`:

```json
{
  "resultType": "task",
  "taskId": "build-7f3a9c2e",
  "status": "working",
  "statusMessage": "Compiling, 40 of 212 files done",
  "createdAt": "2026-10-22T14:03:07Z",
  "lastUpdatedAt": "2026-10-22T14:03:07Z",
  "ttlMs": null,
  "pollIntervalMs": 10000
}
```